Kwame, a data science student, is working through a notebook on answering questions from documents. He has reached the final round of tests and needs to know which searchable store to create and which data file to fill it from.

In the Claude Cookbook's retrieval augmented generation guide (July 2024), Level 3 adds re-ranking with Claude on top of summary indexing. Its evaluation begins by creating a vector database from the guide's Python class `SummaryIndexedVectorDB`, whose entries carry a summary along with a heading and text:

```python
level_three_db = SummaryIndexedVectorDB("anthropic_docs_v3")
level_three_db.load_data("data/anthropic_summary_indexed_docs.json")
```

The database is named `anthropic_docs_v3`, and `load_data` reads the summary-indexed Claude documentation from `data/anthropic_summary_indexed_docs.json`. The resulting `level_three_db` object is what the retrieval evaluation searches. Kwame also needs API keys from Anthropic and from Voyage AI, which supplies the embeddings.